The morning after a pilot update, testers at a shipping company see an error in Claude Desktop instead of answers. Ingrid, the network engineer, recalls that the configured gateway address still begins with `http` and that the gateway forwards callers to its `https` address.

That redirect explains the error. For third-party (3P) deployments, Claude Desktop v20.24353.0 (2027-01-05) began showing an error if the gateway redirects model requests to another host, to another port, or from `http` to `https`.

The fix is to skip the redirect. Ingrid sets the provider's base URL to the final address, which in her gateway setup means `inferenceGatewayBaseUrl`. Administrators whose gateway redirects should make this change before they update, so she does it before the remaining devices get the version.